**Three things a follow-up about Skill output needs**

"What was the total revenue?" refers to data that an Agent Skill generated in an earlier Claude Messages API request. Beyond the updated messages, the follow-up needs the same Skills listed again, the code execution tool declared again, and a link to the earlier execution state. With the Python SDK, those pieces look like this:

```python
container={
    "id": response1.container.id,
    "skills": [{"type": "anthropic", "skill_id": "xlsx", "version": "latest"}],
},
tools=[{"type": "code_execution_20250825", "name": "code_execution"}],
```

The link to that state is the container ID, read from the first response.